Five near-identical setup classes had piled up in a Java product that writes auction-lot descriptions, one for each cloud where a customer reaches Claude. The developer wondered whether the connection code really differed that much.

In the Anthropic Java SDK it follows one pattern. A `Backend` is the platform-specific object that the client is given, and every one can be created in two ways, with `fromEnv()` or with `builder()`. That holds for `VertexBackend`, `BedrockMantleBackend`, `BedrockBackend` and `FoundryBackend`, and for `AwsBackend` and `GoogleCloudBackend`, which are both in beta. Whichever is chosen goes to `.backend()` on `AnthropicOkHttpClient.builder()`:

```java
AnthropicClient client = AnthropicOkHttpClient.builder()
    .backend(FoundryBackend.fromEnv())
    .build();
```

Targeting a different platform changes the backend expression and the build file. Each platform has its own artifact, such as `com.anthropic:anthropic-java-foundry`, installed alongside the base `anthropic-java` dependency.